**If-then rules for installing the Claude button on a web page**

Four conditions of a site decide how the Claude button, used for sign-in with Claude and for Linked billing, is installed. The button is part of Claude Platform OAuth, which is a Beta Service: endpoints, parameters and behavior can change, and it might not be suitable for production use. CSP below means Content Security Policy.

| If | Then |
| --- | --- |
| The CSP allows inline styles | Put the button's `<style>` block in the page's `<head>` |
| The CSP doesn't allow inline styles | Put the block's rules in the site's style sheet |
| The back-end route works as a link | Use `<a class="claude-button">` where the button should appear |
| The route needs a form submission, such as a `POST` | Use `<button type="submit" class="claude-button">` inside a form whose action is the route |
| A form is used and the CSP has a `form-action` directive | Add `https://auth.claude.com` to that directive |

The last row exists because the application's route redirects to `https://auth.claude.com`. Displaying the button is a separate matter: the `<a>` element holds the logo as inline SVG, so no Anthropic host has to be listed in the CSP for the button to show.

The form version keeps the logo, the words and the styles of the link version:

```html
<form action="/auth/claude" method="post">
  <button type="submit" class="claude-button">
    <svg xmlns="http://www.w3.org/2000/svg" viewBox="0 0 24 24" width="20" height="20" aria-hidden="true">
      <!-- the logo's path element, fill #D97757 -->
    </svg>
    Sign up with Claude
  </button>
</form>
```